**Is `max_tokens` the only way to tell Claude Opus 5.6 about token limits? My agent runs through many tool calls and I'd like it to know its total allowance.**

There is a separate feature for that: the task budget, which is in beta. A task budget tells Claude Opus 5.6 how many tokens it has for a full agentic loop, meaning the whole sequence of steps in your agent's run.

To use it, send the beta header `task-budgets-2026-03-13`; the feature needs it. Task budgets are among the recommended things to try when Messages API code moves to Claude Opus 5.6 from Claude Opus 4.8, 4.7, 4.6, 4.5, or 4.1.